**Q: My Archil token had expired and a session in the EDGAR demo failed. Will it retry once I fix the token?**

It won't. In the Archil EDGAR demo from anthropics/claude-quickstarts, `on-work.py` is the script that handles each claimed session. If it exits non-zero, for example because of a bad disk ID or an expired token, the poller stops that work item and the session is not re-queued. You need to fix `.env` and create a new session.

A related behavior sets the demo's concurrency. The `ant` CLI stops a work item when `on-work.py` returns, so one poller serves one session at a time. To run sessions in parallel, `start.sh` launches several pollers, with the count set by `WORKERS`, which defaults to 3.